# Questions and Answers: Looking Up Zoom Commerce Paths in the Zoom Plugin

**Where does the Zoom plugin list Commerce endpoints?**
The partner-built Zoom plugin in the GitHub repository anthropics/knowledge-work-plugins keeps them in `skills/rest-api/references/commerce.md`, which is described as the authoritative endpoint inventory for Commerce.

**Where do the listed paths come from?**
They are generated, together with the methods, from the `paths` object of the official Zoom API Hub OpenAPI document. The file mirrors that document, which is found at https://developers.zoom.us/api-hub/commerce/methods/endpoints.json.

**Can path names be taken from the plugin's examples instead?**
The plugin's rest-api skill says no. Its `../examples/` folder is for orchestration patterns and is not the canonical source of path names. Endpoint discovery and inventory are the job of the Commerce reference file.

**Which endpoints create a customer account and add contacts?**
Both sit in the Account Management tag. `POST /commerce/account`, operation ID `createAccount`, creates an end customer account. `POST /commerce/account/{accountKey}/contacts`, operation ID `addAccountContact`, adds contacts either to an existing end customer or to your own account.

**What can be done with billing documents?**
The Billing tag lists three operations, and all of them use GET. `getAllBillingDocs` at `/commerce/billing_documents` gets all billing documents for a distributor or a reseller. `downloadBillingDoc` at `/commerce/billing_documents/{documentNumber}/document` gets the PDF document for a billing document ID. `getInvoiceDetail` at `/commerce/invoices/{invoiceNumber}` gets detailed information about one invoice for a distributor or a reseller.